**Key shows up twice from my TypeScript client**

*I added `X-Api-Key` to `defaultHeaders` for our gateway, and now requests carry the key in two headers. How do I get rid of the extra one?*

Null out `Authorization`. Version 1 of `@anthropic-ai/sdk`, the Anthropic TypeScript SDK for Claude API version `2026-10-21`, sends `apiKey` as `Authorization: Bearer <key>`, and adding your own header doesn't turn that off. Set both entries:

```typescript
const client = new Anthropic({
  apiKey,
  defaultHeaders: { "X-Api-Key": apiKey, Authorization: null }
});
```

`Authorization: null` is the part that stops the second copy. One exception applies: the SDK's environment work poller and worker are given a key of their own, so their requests leave out both the `X-Api-Key` and `Authorization` default headers.